Writing an eval runner for a meeting-notes summarizer, a developer wonders which files each pass should leave behind, and whether the runner must also maintain the table of scores across rounds.

The `/claude-api hillclimb` workflow, which iterates on a Claude-powered app against a fixed eval, gives each round a directory `vN/` and expects three outputs there:

```
vN/results.jsonl              per-case results
vN/summary.json               the aggregate
vN/traces/<id>_rep<k>.json    every case's transcript
```

In the trace name, `<id>` is the case and `<k>` is the repetition number.

The score table, `trajectory/scores.tsv`, is not the runner's job. The report builder regenerates it from those files, whether it is the full builder or the lite one. The summarizer's runner writes the three outputs above and leaves `trajectory/scores.tsv` alone.